**Q: My teammate and I disagree in code review. She overwrites when a memory `create` hits an existing file, and I say the handler has to refuse. Who's right?**

Both designs are acceptable for the Claude API memory tool (`memory_20250818`). Refusing is the reference behavior: the handler returns `"Error: File {path} already exists"`. Overwriting the file is a valid implementation choice as well, so her version isn't a bug.

The collision does need a deliberate branch in your handler, because the tool description that Claude sees says `create` "creates or overwrites" a file. Expect `create` calls on paths that are already taken. If you go with refusal, flag the tool result as an error:

```json
{
  "type": "tool_result",
  "tool_use_id": "toolu_01C4D5E6F7G8H9I0J1K2L3M4",
  "content": "Error: File /memories/notes.txt already exists",
  "is_error": true
}
```